Excluding Anthropic's IP ranges from a Microsoft Entra Conditional Access policy is the recommended fix for Claude's Microsoft 365 connector when the policy enforces sign-in frequency or is based on location. It removes that policy from all members' connector activity and must not be applied to a device compliance policy. The error code helps decide whether the fix fits. A sign-in frequency policy produces `AADSTS70043`. A policy set to block access produces `AADSTS53003`, where the exclusion applies if that policy is location-based; the sign-in log's Conditional Access tab names it.